A puzzle publisher has an agent compose daily crosswords, each saved as a file. The developer is about to build a step in which the agent pushes finished puzzles to the publisher's own storage server.

Claude Managed Agents (beta) already provides a way out for such files. Whatever the agent writes to `/mnt/session/outputs/` during a session is captured automatically by the Files API, and the application can list and download it afterwards. The list is narrowed to one session with `scope_id` set to the session ID, plus the `managed-agents-2026-04-01` beta header.

Two conditions apply. The agent must have the `write` tool, or `bash`, enabled, because otherwise it cannot create the output files. The directory also does not exist in a self-hosted sandbox, where tools execute in a container that the developer controls; there the developer collects the files.